During hour-long sessions with a pair-programming assistant, responses slow down as history piles up, so the developer has been dropping the oldest message from the request on every turn. Client-side trimming of that kind restarts the prompt cache every turn. Context editing on the Claude API suits a long conversation better: it clears older content on the server and restarts the cache only when it clears.

Each clear does restart the cache at that point, so frequent small clears waste the benefit. The developer should clear enough content at once to make each restart worthwhile. Cleared material is also gone from what the model reads, so recall needs testing on an eval, for example by asking about a design decision made early in the session. Current parameters and availability are in the Context Editing documentation.